**Rollback in an AI-native pipeline**

Rollback should be the most rehearsed path in a pipeline where Claude Code deploys. It takes the form of a single command the agent can run, and teams exercise it regularly in staging. The AI-native SDLC playbook's closing the loop play (Stage 6: Maintain) invokes this rollback when a control band is breached, so it must already be proven by then.